**I'm early in my career in health tech. What skill did Epic's Seth Hain say matters most as AI develops?**

His answer to Anthropic's Jonathan Dahlberg was "Openness to adapting." Hain, SVP of R&D at Epic, said the people moving ahead in leaps and bounds are those exploring and quickly adapting to what the technology makes possible. He paired that with deep knowledge of care. A medical record moving from the emergency department (ED) to the back office and then to the patient caring for themselves at home with follow-ups involves over a hundred handoffs between individuals. Someone who understands that and has spent time immersed in it, he said, will be able to guide these tools to create the next generation of software and capabilities.